Claude Opus as orchestrator and Claude Haiku as workers is a pairing that the Claude Cookbook recipe of December 19, 2024 suggests considering for the orchestrator-workers pattern. The orchestrator is the LLM that analyzes a task and defines subtasks, and the workers are the LLMs that each complete one. The purpose of splitting the roles between two model families is to optimize cost against quality. The suggestion names the families only, without specific versions.